**Structured outputs in a Message Batch: check the stop reason**

Structured outputs, the Claude feature in which a request supplies a schema for the response, call for one extra check in the Message Batches API. Look at the stop reason before using a `succeeded` result, the result type for a successful request. In rare cases that result might not match your schema. On models later than Claude 5.5, a stop reason can tell you when such a mismatch has happened.